Building a Claude skill starts with concrete examples of its use and ends with iteration based on real usage. Four steps lie between them. The author plans the reusable scripts, references and assets, runs `init_skill.py` to initialize the skill, implements the resources and writes SKILL.md, and then runs `package_skill.py` to package the result. Order matters, and skipping a step requires a clear reason that it does not apply. These six steps make up the Skill Creation Process in skill-creator, found in the anthropics/financial-services GitHub repository.